**Writing a parser for Claude API responses. What does `input_transformations` look like, and can I throw on values I don't know?**

Don't throw: skip any entry whose `type` or `reason` you don't recognize. The array sits next to `usage` when the request carries the `thinking-binding-controls-2026-08-01` beta header and the model supports thinking. Entries describe a thinking block from your request with `type`, `path`, and `reason`:

```json
{
  "input_transformations": [
    {
      "type": "thinking_dropped",
      "path": "messages.1.content.0",
      "reason": "prefix_binding_mismatch"
    }
  ]
}
```

An empty array tells you two things: the API dropped no thinking blocks, and it let no invalid ones through to the model.